A data analyst is asked to prepare a recurring session in which the team looks past short-term movements and judges whether its goals are on course. The Monthly Metrics Review, described by the metrics-review skill in Anthropic's product-management plugin, fits that request. It runs 30-60 minutes with the product team and key stakeholders.

The agenda opens with the full scorecard of L1 metrics (health indicators such as acquisition, engagement and retention) with month-over-month trends, followed by progress against quarterly OKR (Objectives and Key Results) targets. Cohort analysis asks whether newer cohorts perform better, feature adoption asks how recent launches are doing, and segment analysis looks for divergence between user segments.

The session ends in action: the group identifies 1-3 areas to investigate or invest in, and updates priorities if the metrics reveal new information.